"Meeting Notes - Security IG" is a category in GitHub Discussions of the modelcontextprotocol/modelcontextprotocol repository. The Security Interest Group of the Model Context Protocol (MCP) posts the notes from its meetings there. The category's address is https://github.com/modelcontextprotocol/modelcontextprotocol/discussions/categories/meeting-notes-security-ig, and IG in its name stands for Interest Group.